One error handler covers everything in a fishing-charter booking assistant: it catches failed HTTP requests. The developer wonders whether that is enough now that Claude writes scripts to compare boat availability.

It misses one of the two common errors in programmatic tool calling, the Claude API feature in which code in a code execution container (tool version `code_execution_20260120` or later) invokes an application's tools.

The handler does see `invalid_request_error` on `tool_choice`, which arrives as an HTTP 400 error response. It occurs when `tool_choice` names a tool whose `allowed_callers` doesn't include `"direct"`. Adding `"direct"`, or removing the tool from `tool_choice`, fixes it.

`invalid_tool_input` appears elsewhere. It means that invalid parameters were passed to the code execution tool, and it shows up inside the response as the `error_code` on a `code_execution_tool_result` error block. The developer needs a second check that walks the response's content blocks for it.